**Field guide: four cell results and what each one licenses**

An eval-driven cost search for a Claude app tests cells, each a model tier paired with an effort level, against a quality floor fixed in advance. The current best passing cell is the incumbent. The four results below come from two measured migrations, and each supports a narrower conclusion than it first appears to.

**The first cell passes or fails.** The entry cell is the highest cost-plausible new-generation tier at low effort. Its result identifies the regime for the price of one bounded probe. It cleared the floor on the ordinary-workload eval and fell short on the frontier-hard eval, and that split separates upgrades that serve as a cost lever from upgrades that serve as a quality lever.

**A cell passes narrowly.** A margin inside the noise bar licenses a second run, and promotion waits for it. On the frontier-hard eval, the cell that passed by a single point at 11 of 20 later drew a 6 on the identical configuration.

**A cell is cheap and scores poorly.** Low cost qualifies a cell for testing and nothing more. The frontier-hard program's mid tier at medium effort undercut the incumbent's cost and failed badly, so the higher tier at medium effort stayed the incumbent.

**A frontier-tier cell is run after cheaper cells pass.** This result measures the quality ceiling. In the ordinary-workload migration, the program ran such a cell, but the walk reaches the cost winner without it. Label it as the declared quality probe, separate from the cells that compete on cost.